**Quick sanity check for a test: I want to fetch page two of my Message Batches and count what's on it. Is the sync version in Python a different API from the async one?**

The pattern is the same in both clients of the Anthropic Python SDK, and the only difference is `await`. Get the first page, confirm that a second one exists, fetch it, and measure its `.data`, which holds that page's items. With the async client:

```python
first_page = await client.messages.batches.list(limit=20)

if first_page.has_next_page():
    next_page = await first_page.get_next_page()
    print(len(next_page.data))
```

With the synchronous client:

```python
first_page = client.messages.batches.list(limit=20)

if first_page.has_next_page():
    next_page = first_page.get_next_page()
    print(len(next_page.data))
```

`has_next_page()` is called without `await` in both versions.